**The `claude-fable-5-2` model ID**

`claude-fable-5-2` identifies Claude Fable 5.2 on every platform that offers the model, with Amazon Bedrock as the one exception. A Bedrock request sends an inference profile ID instead, such as `global.anthropic.claude-fable-5-2`, and it goes to the `bedrock-runtime` endpoint. No other Bedrock endpoint serves Claude Fable 5.2. In Python:

```python
model = "claude-fable-5-2"  # every platform except Amazon Bedrock
model = "global.anthropic.claude-fable-5-2"  # Amazon Bedrock, bedrock-runtime
```